**Q: Should "don't narrate between tool calls" go into the shared prompt template for all our Claude API agents?**

Not as a blanket default. Treat it as a latency candidate to test, agent by agent.

First ask whether anyone reads the text that agent writes between its tool calls. The instruction fits only where nobody does. Then check quality: on long tasks, that commentary can help keep the model on track, so removing it may save output tokens while making results worse. A long data-migration agent is the kind of case to watch.

Run each agent with and without the instruction on its eval, the test tasks that score it, and compare both seconds and quality. Keep the line only where it holds up.